The day after her team moved its self-hosted Claude Code sessions behind a proxy, a mobile developer found that a session could no longer clone a dependency over HTTPS. The URL was correct, and the clone worked from her laptop.

This is how the self-hosted Agent Proxy (public beta) treats hosts that nothing allows. A session's request is refused when no Claude Tag bundle, and no directly added connector or domain, allows the host. A bundle is a named set of access, such as connectors and allowed domains. Anthropic hosts allowed by default are the exception. HTTPS git clones fall under the same rule unless they use Anthropic-managed git.

To fix the clone, an admin can allow the git host in a bundle that applies to her sessions or through a directly added connector or domain. Alternatively, the clone can use Anthropic-managed git.